# Inside `failed_checks`: turning an activation failure into a task list

Activation is the Admin API step at which Anthropic checks a registered bucket, called External Storage, for customer-owned storage in Enterprise Frontier Safeguards (beta). A failed check gives a 400 error with `error.details.error_code` equal to `storage_verification_failed`, on Amazon S3 and Google Cloud Storage alike. The problems are in `error.details.failed_checks`.

For Amazon S3, every problem has `check`, `role` and `message`, so a short Python loop over the parsed response `body` prints the work to do:

```python
for problem in body["error"]["details"]["failed_checks"]:
    print(problem["check"], problem["role"], problem["message"])
```

The general rule on Amazon S3 is to fix the whole list and call activate again. `already_registered` is the exception. When it is the only object in the list, another Anthropic organization has used part of the setup (a deleted organization's External Storage can still count), or a different AWS account holds the bucket name. The path from there has up to three stages:

1. If another organization has used this AWS account, keep the account, make sure that the setup file for this bucket was deployed, and activate again.
2. If that fails, or no other organization has used the account, register a new bucket with a new name and its own key and roles.
3. If the new bucket meets the same failure, tell the Anthropic account team.

On Google Cloud Storage, each `message` is the instruction to follow, with two details. Applying the setup again calls for a 10-minute wait before the request is resent. And when a `message` asks for new External Storage, the activate request is sent for the new one instead of the old.